A research lab runs all of its data pipelines on Google Cloud, and Tomás, the lab's only software engineer, has been asked to add Claude summaries of field reports without leaving that platform. The shared environment he inherited has version 0.10.0 of the Anthropic Python SDK installed, and he wonders whether he must write the HTTP calls by hand.

He doesn't, because the Anthropic Python SDK added support for Google Vertex in version 0.11.0, released on 2024-01-23. His 0.10.0 install, from 2024-01-18, predates that support, so the fix is to upgrade to at least 0.11.0. One date matters when he reads old notes from that period: the Vertex API was still in private beta until version 0.21.0, released on 2024-03-19, reported that it no longer was.